A customer outside Project Glasswing who wanted the most capable Claude model open to everyone on June 9, 2026 had to accept 30-day data retention to use it, because the model was not offered under zero data retention. That model was Claude Fable 5, requested as `claude-fable-5`. Project Glasswing participants were the audience for the other model released on that date, Claude Mythos 5, which has the ID `claude-mythos-5`.